Release planning at a company making point-of-sale software for florists runs a year ahead. The product manager wants a calendar entry for the date by which each Claude model in the product might need replacing, and the developer has been guessing from release gossip.

No guessing is needed, because every Claude model has a lifecycle status and a retirement commitment. Anthropic lists both on the Model deprecations page, platform.claude.com/docs/en/about-claude/model-deprecations.

For the latest models, retirement is not sooner than these dates:

- Claude Haiku 5.5: October 7, 2027
- Claude Fable 5.2: November 9, 2027
- Claude Opus 5.6: December 21, 2027
- Claude Sonnet 5.6: December 21, 2027

Each date is the earliest possible retirement, so the calendar entry should say "not before". A retired model may still be available on other cloud platforms; Claude Sonnet 4.5, for instance, is retired except on Amazon Bedrock (bedrock-runtime). Anthropic's migration guides cover moving to a newer model.